Before sending a summary to her director, a policy researcher wants to know where each statement came from. She has been burned by AI-written text that sounded confident but could not be traced to anything her team had actually written.

Claude Cowork, a version of Claude that reads files on the user's computer and uses connected work apps, is presented as an answer to that worry. According to Anthropic's Claude Cowork product guide, it produces "polished output you can trust, with citations back to the real files and messages instead of plausible-sounding text assembled from nothing." The citations point to actual documents and messages, which gives the researcher a way to follow a claim in the output back to the file or message behind it.